Indentation is the open question in a Python code review at a podcast-directory startup. The script has Claude visit show homepages, and its author placed the loop that prints messages after the block that opens the browser, at the left margin.

For the SDK browser toolset (beta), a provider's driver, the object that operates the browser, can be opened as a context manager. Both the call creating the tool runner and the loop over its messages belong inside that `with` block, so the whole run happens there:

```python
from anthropic import Anthropic
from example_browser_provider import ExampleBrowser  # made-up provider

client = Anthropic()
with ExampleBrowser() as browser:
    runner = client.beta.messages.tool_runner(
        model="claude-opus-5-6",
        max_tokens=1024,
        tools=[browser],
        messages=[
            {"role": "user", "content": "Open example.com and tell me its heading."}
        ],
    )
    for message in runner:
        print(message)
```

`ExampleBrowser` and `example_browser_provider` are placeholders. Substitute a real provider's class and package, configured according to that provider's docs.